The `Transcript writes are failing` warning in Claude Code appears at one of two points, depending on the error. It shows on the first failure for conditions that don't clear on their own: a full disk, an exceeded disk quota, a read-only filesystem, a path over the filesystem's length limit, or a permission error on macOS and Linux. For most other errors, permission errors on Windows among them, it shows after repeated failures spanning at least a minute.